Rafael is studying for his first accounting job and keeps mixing up where taxes, interest and overhead sit on a profit and loss statement. He wants one fixed top-to-bottom order to check his practice work against.

The income statement template in the financial-statements skill, part of the finance plugin in Anthropic's knowledge-work-plugins repository, gives such an order. It opens with revenue, split into product, service and other, summed as total revenue. Cost of revenue follows, then gross profit. Operating expenses come next and sum to total operating expenses, which leads to operating income (loss). Below that sit other income (expense) and income before taxes, then income tax expense, and the statement ends with net income (loss).

From this Rafael can see that operating expenses fall below gross profit, that other income (expense) comes after the operating result, and that tax is the last deduction before net income (loss).